**Question:** First week with Claude tool use in TypeScript. A senior dev told me the SDK has "helpers" so that I don't validate tool arguments by hand. What did she mean?

**Answer:** She meant the tool helpers, which Anthropic released in beta on September 17, 2025 for the TypeScript SDK and the Python SDK. Their purpose was to make creating and executing tools simpler, and the release had two parts. One was type-safe input validation, which is the piece she described: it checks the inputs going to your tools. The other was a tool runner, which handles tools automatically over the course of a conversation. The TypeScript details were published in the tool helpers part of `helpers.md` in the `anthropic-sdk-typescript` repository, and the Python details in `tools.md` in `anthropic-sdk-python`.